VPPA, CPNI, DPPA and TCPA are the examples that the use-case-triage skill, in Anthropic's claude-for-legal privacy-legal plugin, gives under "another sectoral federal regime." They follow GLBA, HIPAA, FERPA and COPPA in the federal overlay question that Claude asks at the start of the mandatory assessment check. The skill pairs VPPA with video-viewing records, CPNI with carrier data, DPPA with DMV records, and TCPA with SMS/call consent.